The developer of a PHP quiz builder for pub trivia nights put `X-Api-Key` among the client's extra headers so that a proxy could find the Claude key. Ordinary calls carry it, yet some calls under `$client->beta` arrive at the proxy without it.

In the PHP Anthropic SDK, a request with its own `extraHeaders` replaces the client's, and every endpoint under `$client->beta` that needs a beta header has them. On API version `2026-10-21`, where the key is sent in `Authorization`, move it with a middleware passed in `requestOptions`:

```php
use Anthropic\Client;
use Psr\Http\Message\RequestInterface;
use Psr\Http\Message\ResponseInterface;

$sendXApiKey = fn (RequestInterface $request, callable $next): ResponseInterface => $next(
    $request->withoutHeader('Authorization')->withHeader('X-Api-Key', $apiKey)
);

$client = new Client(apiKey: $apiKey, requestOptions: ['middleware' => [$sendXApiKey]]);
```

The middleware removes `Authorization`, adds `X-Api-Key`, and hands the request to `$next`. Remove the header from the client's `extraHeaders`.